Sizing a meal-kit company's menu agent for Kubernetes, a developer counts 40 browser tabs at peak and proposes allowing exactly 40 open connections per server.

That count misses some traffic. On a self-hosted Claude Managed Agents server, `server.max_connections` (`CMA_SERVER__MAX_CONNECTIONS`) is the most connections held open at once on `server.addr`, and event streams, worker polls, and health probes all count toward it. Once the limit is reached, a new connection waits until another closes or its client gives up. A health probe can be the one left waiting, and on Kubernetes the kubelet restarts a pod whose probes wait too long. Forty streams could therefore fill a cap of 40 and get the pod restarted.

A cap has to leave room for workers and probes on top of the streams. The default sets no limit:

```yaml
server:
  max_connections: 0
```